**Q: I assumed our blocked-sites list only covers the Claude Chrome extension. Do I need a second list for the browser inside the desktop app, or for Claude Code?**

No, one set of lists covers them all. On Team and Enterprise plans, your organization's site allowlist and blocklist apply to both the Claude in Chrome extension and the built-in browser in Claude Desktop. That coverage includes the browser in Claude Code. A site you add to the blocklist is therefore blocked whichever of these browsers Claude is using, and the allowlist works across them in the same way.

For organizations that handle sensitive data, Anthropic's recommended practice is a restrictive allowlist.